Thinking blocks that carry a `signature` but an empty `thinking` field are the default output of Claude Haiku 5.5 on the Messages API. An application that showed summarized thinking from Claude Haiku 4.5 will find no thinking text to show after migrating unless it changes the request. The summaries return once the request sets `thinking: {"type": "adaptive", "display": "summarized"}`.